**Investor wants look-through data in their own format. Can Claude do that?**

Anthropic's guide "The AI investment firm" says it does. When investors request exposure cuts, look-through data, or capital-account reports, Claude prepares them in the investor's template, and it draws on systems of record to do so. The format therefore comes from the investor making the request, while the data comes from the systems of record. The guide places this task among investor relations use cases, under preparing for meetings and handling investor requests, and it says that data requests go out sooner as an outcome.